While testing a book club's video app on his iPhone, Oluwaseun notices that the code draws a square for each person using a list of expected attendees that the screen keeps for itself. He asks the developer what that grid should really be based on.

The video-sdk skill of the partner-built Zoom plugin, in GitHub's anthropics/knowledge-work-plugins repository, gives a firm rule in its iOS design guidance: "Render participant tiles from delegate-driven state only." Participant tiles are those per-person squares. Delegate-driven state is state updated by the delegate callbacks that the Zoom Video SDK emits.

In the plugin's recommended architecture, those callbacks flow into the Session Store / Coordinator, the layer that the SwiftUI or UIKit interface talks to. The word "only" excludes the screen's own attendee list as a basis for tiles, so the developer would draw the grid from state that the callbacks have updated.